# Worked example: a request for direct database access

Suppose a plant runs a legacy ERP on its own servers and no higher rung of the access ladder works. The plant manager proposes pointing Claude at the ERP's production database. The custom-connector skill of the Claude for Manufacturing plugin handles this as Tier 4 of its seven-tier ladder, the read-only database view or replica.

**Declining.** The skill rules out working directly against the live production database. In the ladder's words, a badly scoped query there "is a plant outage, not a bug." Work runs on a read-only view or a replica, and only once the customer's database administrator (DBA) has signed off.

**Offering the alternative at once.** The refusal is meant to arrive together with a draft view definition. That draft is a `CREATE VIEW` statement selecting only the columns the scoped need requires, and every column carries a comment naming the dataset field it feeds. The DBA reviews it, creates the view and owns it. Nobody asks for schema-wide access.

**Naming the risks.** The manager is told that vendor upgrades can change the schema silently, leaving a query that raises no error but returns wrong results or none. The manager is also asked to confirm the company's position on vendor support, since some ERP vendors regard direct schema access as voiding it, and the commercial risk is the customer's.

**Noting the benefit.** For on-premises legacy systems this tier is often the only route, and it is sometimes better than an API because it reaches history the API does not.

Tier 2 of the ladder is similarly strict about read-only access. A community MCP server's listing may claim to be "read-only", but a claim is not enforcement. The server gets a read-only account, and contradictory listings are treated as meaning write access.